**What is the Corporate Legal plugin in the Claude marketplace actually for?**

Corporate Legal is a plugin listed in the Claude marketplace at claude.com/marketplace/plugins/corporate-legal, and its listing describes four kinds of corporate legal work. It runs M&A diligence at scale with cited tabular review. It builds disclosure schedules and closing checklists. Board work is covered too, with board consents and minutes drafted in house format. The fourth job is tracking entity compliance deadlines across jurisdictions. Taken together, the listing's description spans deal work, board paperwork and entity upkeep.